# Pre-Delivery Checklist for a Financial Model Built with the xlsx Skill

These review questions follow the requirements that the `xlsx` skill gives Claude in the Excel demo of Anthropic's `claude-agent-sdk-demos` repository.

**Are there any formula errors?** The permitted count is zero, for any Excel model. The skill lists #REF!, #DIV/0!, #VALUE!, #N/A and #NAME? as the errors that must be absent at delivery.

**Have the five error-prevention checks been done?** For financial models they are:

- Confirm that all cell references are correct.
- Look for off-by-one errors in ranges.
- Make sure formulas are consistent across all projection periods.
- Test edge cases, such as zero values and negative numbers.
- Confirm that no unintended circular references exist.

**Is each hardcoded value documented?** A hardcode is a value entered directly instead of calculated by a formula. Its note goes in a comment, or in cells beside the value if it is at the end of a table. The format is "Source: [System/Document], [Date], [Specific Reference], [URL if applicable]". Two of the skill's examples are:

- "Source: Company 10-K, FY2024, Page 45, Revenue Note, [SEC EDGAR URL]"
- "Source: Bloomberg Terminal, 8/15/2025, AAPL US Equity"

**Do zeros, percentages and multiples display correctly?** Every zero, including a zero percentage, should appear as "-" by means of number formatting such as `$#,##0;($#,##0);-`. The default for percentages is one decimal, `0.0%`. Valuation multiples, for instance EV/EBITDA and P/E, take the `0.0x` format.